An equity analyst covering oil and gas companies has a question about an energy market and would rather type it as an ordinary sentence than work out a database query. Her firm subscribes to Rystad Energy's data.

Rystad Energy - Ask Data, a plugin listed in the Claude marketplace, fits this need. It connects Claude to Rystad Energy's databases, which are organized as data cubes, and its listing describes it as a way to extract data intelligence across all energy markets. After adding the plugin to Claude, the analyst asks her analytical question in plain language. The numbers come from Rystad's proprietary datasets, such as UCube, PowerCube and other product cubes, and they arrive directly in the Claude conversation where she asked.